"Reports are slow sometimes" is all the ticket says. Daniel, a developer at a logistics firm, doesn't yet know whether the cause is a query, a cache, or the page itself, so he can't write down what a finished fix looks like.

This is exploratory work with unclear requirements, and it fits a local Claude Code session better than a cloud session. A local session runs in Claude Desktop, the terminal, or an IDE on Daniel's machine, while a cloud session runs on cloud infrastructure and suits tasks that can be described exactly up front. When he is figuring out how to solve a problem or investigating different approaches, the local back-and-forth lets him refine his request as he learns. Daniel can ask Claude about one suspected cause, read the answer, and narrow the next question, clarifying requirements that weren't obvious at the start.